Suppose you have found a Claude Code prompt that does its job well on your project, and you want teammates to be able to use it too. They can run it as a `/command`, such as a `/precommit` command that runs the linter and tests and then drafts a commit message. The way to get there is to save the working prompt as a skill, which makes it runnable by anyone on the team.